**Q: I already spent a weekend researching my client's issue and have a few cases. Can the clinic plugin do anything with that, or does it only start from scratch?**

You can upload it. Step 4 of the research-start skill, in the legal-clinic plugin of Anthropic's claude-for-legal repository, tells Claude to read research a student has already done and work out what is covered and what is missing. The response summarizes what you have, then names the gap: whatever the research roadmap suggests that you haven't found yet. It also adds a `[VERIFY: ...]` flag on a case you cited, telling you to run it through a citator to verify that it is good law, because the case may have been distinguished or limited.